**Q: Disabled `workflows` on the agent an hour ago, but an older session still started a run. Shouldn't the update have applied everywhere?**

It applies only to sessions created after the update. In Claude Managed Agents (beta), a session takes a copy of the agent's dynamic workflows setting at creation time, and later edits to the agent leave that copy untouched. Your older session was created while `workflows` was enabled, so its agent can still start workflow runs. To work with the updated setting, create a new session. In Python:

```python
session = client.beta.sessions.create(
    agent=agent.id,
    environment_id=environment.id,
)
```

The reverse holds too: turning workflows on for an agent doesn't give the feature to sessions that were created while it was off.